**A log level setting that seems to do nothing**

Wanting less log chatter while testing her server, Priyanka lowered the log level in her MCP Inspector server entry. The change had no effect.

Two fields in an Inspector catalog entry (one server's settings in the `mcpServers` object) work together here. `protocolEra` selects the protocol era of the connection and takes `legacy`, `auto` or `modern`, with `legacy` as the default. `modernLogLevel` is the per-request log level stamped on modern connections. It defaults to `debug` and can also be `off`. Legacy connections ignore it.

Priyanka never set `protocolEra`, so she was connecting as `legacy` and her level was ignored. To test over a modern connection at `info`, she sets both fields:

```json
{
  "type": "http",
  "url": "https://api.example.com/mcp",
  "protocolEra": "modern",
  "modernLogLevel": "info"
}
```